Tracked changes mode is a feature of Claude for Word, the Microsoft Word add-in for Pro, Max, Team, and Enterprise plans. In this mode, every edit that Claude makes lands as a revision. The original text shows as a deletion and the new text as an insertion. The user accepts or rejects each revision in Word's native review pane, and every edit should be reviewed before it is accepted.